**Changing the thinking setting during a tool loop (Claude API)**

The thinking setting of a Claude API request, configured through `thinking`, should be changed between turns and held steady inside a tool loop, the back-and-forth in which Claude calls tools and the application returns results. If the setting changes partway through the loop, the API can drop thinking for that request. No error is returned when this happens, so the response simply lacks a thinking block.